**Q: I believe science plans from Anthropic's lesson-plan skill tell the teacher exactly what to watch for while students investigate. True?**

True. In the Lesson sequence section of a `k12-lesson-plan-creation` science plan, every investigation phase carries 3 or more look-fors. Each look-for names the specific student behavior, explains why it matters for the three-dimensional standard (which combines a Science and Engineering Practice, a Disciplinary Core Idea and a Crosscutting Concept), and says what the teacher should do. Discussion phases have their own requirement: each one includes specific science-based prompts instead of generic ones. The phases themselves follow the structure set for the lesson's grade band.